**Q: Magic Patterns, the one in the Claude marketplace. That's a backend code generator, right?**

No, the listing points the other way. According to its page in the Claude marketplace (claude.com/marketplace/plugins/magic-patterns), Magic Patterns is "an AI agent specialized in frontend design." Its stated specialty is the frontend, the part of an application that users see and interact with, and the listing does not mention backend work. The Magic Patterns plugin for Claude matches that focus: it is offered as a way to discuss and iterate on Magic Patterns designs directly from Claude, and two of its three tools, `get_design` and `update_design`, have "design" in their names.